# Lab exercise: try a short-term token with Python on macOS

**Goal:** build a Claude Platform on AWS client in Python that authenticates with a short-term API key, a time-limited token generated from AWS credentials.

**Step 1: install the SDK.** With Homebrew Python or another externally managed environment, `pip install` can fail with a PEP 668 `externally-managed-environment` error. Creating and activating a virtual environment first avoids it:

```bash
python3 -m venv .venv && source .venv/bin/activate
pip install -U "anthropic[aws]"
```

The token generator is a separate library from AWS. Its installation steps are in the README of the GitHub repository `aws/token-generator-for-aws-external-anthropic-python`.

**Step 2: check IAM.** The principal behind the credentials that generate the token needs the permissions for API key authentication. These are the IAM permissions a principal needs for AWS Signature Version 4 (SigV4) signing, including `sts:GetWebIdentityToken` and `sts:TagGetWebIdentityToken`, together with `aws-external-anthropic:CallWithBearerToken`.

**Step 3: generate the token and create the client.** The `AnthropicAWS` client is in beta.

```python
from token_generator_for_aws_external_anthropic import TokenGenerator
from anthropic import AnthropicAWS

token = TokenGenerator(region="us-west-2").get_token()

client = AnthropicAWS(api_key=token, aws_region="us-west-2")
```

**Observe:** the token goes into `api_key`, the same argument that accepts a key generated in the AWS Console. The generator takes `region`, while the client takes `aws_region`.

**Discussion:** this lab runs both steps in one process for convenience. A process that can mint the token locally already has SigV4 credentials, and SigV4 is usually the simpler choice for it. In real use, short-term keys serve an API-calling process that is separate from the one holding AWS credentials.